**Worked example: a feature that is off but still exposed**

Consider a hypothetical, well-regarded server that has been audited many times. Its changelog introduces a new message type and describes it as "not enabled by default". This example follows how the Default Attack Surface Reduction stage, stage 1 of the attack-surface-analysis skill in Anthropic's Claude Security plugin for Claude Code, tells Claude to approach it.

*Reputation.* The audits do not end the inquiry. The stage holds that heavily audited, high-quality codebases still ship default-reachable code that a default install never uses, and Claude is to assume this server does as well.

*The changelog.* Its wording states configuration intent, not reachability. Claude is directed to set changelogs and docs aside and to learn what the default configuration enables from the code that sets the defaults. Suppose that code confirms the option is off.

*The ordering.* Suppose also that the handler parses the incoming message first and consults the option afterward. This is the pattern the stage calls parse-before-check: input is parsed or verified before the code asks whether its type is enabled. The feature is off, yet everything the parser touches is attack surface.

*The axis.* Configuration gating is the relevant reachability axis. It runs from reachable in the default configuration, to reachable only behind an explicit opt-in, to compiled out. Its rule is that code not explicitly enabled must not be reachable, with the enablement check running ahead of any parsing of attacker input, so here the check belongs before the parser.

*A variation.* Had the shipped defaults turned the message type on while no default functionality used it, the rule would apply the other way and the code should move behind an opt-in. If no suitable option existed, adding one that defaults to off would be part of the fix.